**Looking after credentials as a plugin user**

Someone about to use a Claude Code plugin with an MCP (Model Context Protocol) server should have the environment variables in place first and should read the OAuth scopes before granting authorization. Tokens stay private and are rotated on a regular basis, with separate ones for dev and prod. Any `.env` file is kept out of git commits. This advice, six points in all, is the "For Plugin Users" list in plugin-dev's authentication reference.